**Q: Advisor enabled on a Managed Agents agent. Where does the advice show up?**

On the session's event stream. In Claude Managed Agents, the advisor (beta) is the model you set through `advisor` in the agent's `multiagent` block, which the session's primary thread can consult mid-turn. Its guidance is delivered as thread events, so the code that consumes the session's event stream is the place to pick it up.

Don't look for `advisor_tool_result` blocks there. Those blocks belong to the Messages API, where the advisor is a tool of type `advisor_20260301`: the executor model emits a `server_tool_use` block and the advice comes back as an `advisor_tool_result` in the response. An application that supports both APIs therefore reads advice from two different places.